The session on a choir's rehearsal-planning site times out quickly. A logged-in singer starts attaching his Claude account, takes a phone call, and approves ten minutes later. The browser returns with a one-time code, but the site has logged him out. The developer considers finishing anyway, since the server saved the account ID at the start.

Sign in with Claude, currently in beta, rules that out. When a logged-in user adds Claude to an account, the back end runs one more check before exchanging the code for an ID token: the stored account must still be the one logged in to this browser's session.

The check fails if nobody is logged in, as with the singer, and also if a different account is now logged in. In either case the back end leaves the code unexchanged and redirects to an error page.